Some builds on Olu's CI pipeline are already cached and finish the moment they are accepted. Olu wraps the pipeline in a Model Context Protocol (MCP) server and has added a fake "in progress" step so that every job passes through the same stages.

That step is unnecessary under SEP-1686 (Tasks, created 2025-10-20), the preserved design of the experimental tasks feature in the `2025-11-25` specification. A task tracks the execution state of a request and must begin in the `submitted` status. From `submitted` it may move to `working`, `input_required`, `completed`, `failed`, `cancelled` or `unknown`. The receiver, here Olu's server, may go straight from `submitted` to `completed` when execution finishes immediately. A cached build still has to be created as `submitted` first.

SEP-1686 does not reflect later protocol changes; in the draft specification, tasks live in the `io.modelcontextprotocol/tasks` extension (SEP-2663).